**What are Claude Fable 5.2 and Claude Mythos 5.2 meant for, and is one cheaper than the other?**

Neither is cheaper. Anthropic launched the two models together on November 9, 2026, at the same price: $8 USD per MTok (million tokens) of input and $40 USD per MTok of output. At those rates, a request with 100,000 input tokens and 10,000 output tokens costs $0.80 plus $0.40, or $1.20.

Both are built for demanding reasoning and long-horizon agentic work. The model IDs are `claude-fable-5-2` for Claude Fable 5.2 and `claude-mythos-5-2` for Claude Mythos 5.2. Access does differ: Claude Mythos 5.2 is limited to organizations that Anthropic's verification programs have verified.